Priya, a data analyst, spent the afternoon chatting with a research agent running in a container on her laptop. She's finished testing and wants it off, without stray containers or networks left behind before she moves on.

Her agent is the Docker tier (tier 1) of the Claude Cookbook recipe "Hosting your agent", published May 22, 2026, which deploys a Python Claude Agent SDK research agent with Docker Compose. Compose also handles the cleanup. From the notebook's directory, where the `hosting/` folder lives, she runs:

```bash
cd hosting/docker && docker compose down
```

The output shows `docker-research-agent-1` stopping, stopped and then removed, followed by the removal of the `docker_default` network. Each tier in the recipe has its own teardown step, so this command covers the Docker deployment only. The Modal tier uses a separate script.